**Q: I've been hunting for a logging option on the client builder in the Anthropic Java SDK. What am I overlooking?**

Look at the environment instead of the builder. The Anthropic Java SDK enables logging through an environment variable named `ANTHROPIC_LOG`. Setting it to `info` turns logging on:

```bash
export ANTHROPIC_LOG=info
```

When that level doesn't show enough while you chase a problem with your Claude API calls, change the value to `debug`, which produces more verbose logging:

```bash
export ANTHROPIC_LOG=debug
```

Since the switch is an environment variable, you can move between `info` and `debug` without editing the Java code that builds your client.